**Q: Why does the corporate-legal plugin want my materiality threshold at setup?**

The threshold decides which contracts get full review and which get triaged. The cold-start interview, which configures the corporate-legal plugin in Anthropic's claude-for-legal repository, asks M&A users for their materiality threshold for contract review. It suggests three example forms: all contracts, contracts above a dollar amount, or the top N by revenue.

Two of the plugin's skills draw on that answer: /diligence-issue-extraction and /material-contract-schedule. If you share a standard diligence request list that states its materiality thresholds, the interview skill tells Claude to extract them from the document and skip the question.